How can a developer tell that a given Claude model lacks the control for thinking depth, latency and cost? The sign is a missing default: when a model has no default value for effort on the Claude API, the parameter is unsupported there. That is not the case for Claude Sonnet 5.5 or Claude Fable 5.2, which default to `high`, nor for Claude Sonnet 5.6, Claude Opus 5.6 or Claude Haiku 5.5, which default to `medium`.